The ethics and responsible AI use lesson is part of AI Fluency for K-12 Educators, a Claude Academy course. It sets three goals for educators. They learn to apply Delegation (deciding what is worth handing to AI) and Diligence (verifying, attributing and owning the final product) to decisions about student data. They reflect on their values and identify the ethical concerns that matter most to them. They also draft personal ethical commitments for using AI in their practice. A 10-minute video follows Ms. Okafor, a 7th grade science teacher, as she uses AI to work with data and improve her instruction.